**Two Claude Science users, two differently shaped exports**

*For one researcher I get additional sessions in the Compliance API list. For another, extra messages sit inside the conversation transcript. Same product, so what differs?*

App version can explain it. Claude Science does background work of its own, such as naming a conversation, and the list of local sessions (Claude Enterprise sessions on users' machines) can include that work as separate sessions. On newer app versions, the background work includes the reviewer and delegation tracks. On older app versions, some of the work shows up as extra messages within the conversation's own transcript instead.

Both shapes are expected, so an integration reading sessions with `product_surface` set to `claude_science` should handle either.